# Comparing the two Google providers for SSH remote sessions in Claude Desktop on 3P

Claude Desktop on third-party (3P) can get inference from Google Cloud's Agent Platform or from Claude Models on Google Cloud (Anthropic managed). Their credential rules differ for SSH remote sessions, where the Claude Code engine runs on a host reached over SSH. "Host sign-in" below means that the credential works only on a Linux or macOS host that keeps its own Google credentials, and that a Windows host refuses it.

| Credential | Agent Platform | Claude Models on Google Cloud |
| - | - | - |
| Credential helper | Works | Works |
| In-app Workforce Identity sign-in | Works | Not listed as working |
| In-app Google sign-in | Host sign-in | Works if **Google OAuth scopes** is empty or no wider than the default; host sign-in with wider scopes |
| Credentials file | Host sign-in | Host sign-in |
| gcloud sign-in | Host sign-in | Host sign-in |

The main contrast is in-app Google sign-in. Agent Platform always needs a sign-in on the host for it. Claude Models on Google Cloud needs one only when the scopes go beyond the default.

Two limits apply to both providers. A credentials file is refused if it isn't below the user's home directory on the device. Google host sign-ins need Claude Desktop 20.12914.0 or later, and earlier versions refuse in-app Google sign-in.

When the configured credential is a refused kind, the session fails as it starts, unless a launcher starts Claude Code. The credential helper in the first row isn't specific to Google: it also works on a remote host for an LLM gateway, the Claude API, Microsoft Foundry, Amazon Bedrock, Amazon Bedrock Mantle and Claude Platform on AWS.